**What capability flags did the Models API gain in early October 2026?**

*I keep a hand-written table of which Claude models allow thinking off and which take web search. It's always stale. Is there anything to query?*

Two additions cover both columns, and both appeared on `GET /v1/models` and `GET /v1/models/{model_id}`. On October 5, 2026, `capabilities.thinking.types.disabled` began reporting whether each model accepts `thinking: {type: "disabled"}`, the setting that turns thinking off. A day later, on October 6, `capabilities.server_tools` began reporting whether each model accepts the web search and code execution tools. Use the list endpoint to rebuild the whole table, or the single-model endpoint for one ID. For the code execution tool, read `capabilities.server_tools.code_execution`, not the top-level `capabilities.code_execution`.